A publisher's proofreading agent only ever works on manuscripts that editors hand it. The developer added "never look anything up online" to the system prompt, although the real wish is for the agent not to have those tools at all.

Claude Managed Agents (beta) lets an agent definition switch off individual tools of the agent toolset, `agent_toolset_20260401`. Each entry in the toolset's `configs` list names a tool and sets `enabled`. This Python example disables web search and web fetch, which proofreading doesn't use:

```python
agent = client.beta.agents.create(
    name="Proofreader",
    model="claude-opus-5-6",
    system="You proofread manuscripts.",
    tools=[
        {
            "type": "agent_toolset_20260401",
            "configs": [
                {"name": "web_search", "enabled": False},
                {"name": "web_fetch", "enabled": False},
            ],
        },
    ],
)
```

The two tools are now turned off in the agent's definition rather than discouraged in a prompt. The same `configs` pattern suits other agents that don't use the web, such as a contract reviewer.